For deploying an Enterprise Frontier Safeguards (EFS) customer-held S3 bucket, the correct CloudFormation file is the one obtained from the Claude Console. The version printed in Anthropic's documentation exists so that each role's full policy can be read and reviewed, and it should never be run. Its trust policies lack Anthropic's real AWS organization ID: wherever `aws:PrincipalOrgID` is checked, the review copy shows the stand-in value `o-xxxxxxxxxx`.